A team lead in customer support keeps hearing the same objection from her writers: anything an AI drafts will sound bland and generic. She wonders what has changed minds at other companies. In Anthropic's case study of Jamf's Claude Enterprise rollout, the most common trigger for converting skeptical employees was communications drafting. The Jamf employees who worried that Claude would produce generic output changed their position after watching a colleague use it. What they saw was a strong first draft that could be refined in minutes instead of hours. In that account the person still did the refining, and the change of mind came from seeing a coworker's result. Heavy document loads ranked a close second among conversion triggers at Jamf.